A reply from the Claude API may come to rest because Claude was done, or because the text ran into a custom stop sequence. The response's `stop_reason` field, which records the cause of the stop, tells these apart: a natural finish appears as `end_turn`, and hitting the custom sequence appears as `stop_sequence`. Neither value has an action attached to it, unlike `pause_turn`, which can be resumed, or `tool_use`, which asks for a tool to be executed.